**We've run Claude Managed Agents sessions for a while and just saw `workflow_run.status_running` twice for the same `workflow_run_id`. Duplicate delivery? And can we count on it for every resume?**

A repeat is expected after a budget pause. A dynamic workflow run pauses when the session reaches its budget, the spending cap set at session creation, and resumes when you raise or remove that budget. Each of those resumes sends `workflow_run.status_running` again, so one run can produce the event several times.

You can't count on it for every kind of resume, though. When a run resumes after an interrupt, the event might not be sent. Write the handler so that repeats are harmless, and don't block waiting for `workflow_run.status_running` after an interrupt. Managed Agents is a beta API.